**Per-speaker transcription with the Zoom Video SDK**

Transcribing each speaker separately calls for audio tied to one user at a time. The callback that the Zoom plugin's raw audio capture guide names as best for this in the Zoom Video SDK on Windows is `onOneWayAudioRawDataReceived(AudioRawData* data, IZoomVideoSDKUser* user)`. The guide notes that this per-user audio needs special setup. Its example delegate passes both arguments on to `m_audioCapture`, an instance of the guide's `AudioCapture` helper class.

```cpp
void onOneWayAudioRawDataReceived(AudioRawData* data,
                                   IZoomVideoSDKUser* user) override {
    m_audioCapture->OnUserAudio(data, user);
}
```